A magazine fact-checker is handed an AI-written summary of recent events. Before anything runs, she must trace each claim to where it came from, and an answer without references gives her nothing to check.

Summaries produced with the web search tool on the Anthropic API come with that trail. According to Anthropic's May 7, 2025 announcement, every web-sourced response includes citations to source materials, enabling users to verify information directly. Anthropic called this particularly valuable for sensitive use cases that require accuracy and accountability.

The citations are part of how the tool works: Claude searches, analyzes the results, and answers with citations back to the material it used. The launch models were Claude 3.7 Sonnet, the upgraded Claude 3.5 Sonnet, and Claude 3.5 Haiku. The fact-checker follows each citation and compares it with the claim.